# Design note: when a Claude Compliance API 404 should remove an ID from the work queue

Our exporter queues resource IDs and fetches each one from Anthropic's Compliance API. This note sets the policy for HTTP 404 responses.

**Default: remove the ID.** When the message names a resource or a resource type, the ID in the path does not exist or has been deleted. Compliance API deletes are permanent, so for an ID that we knew earlier the content is usually gone. A delete call or a retention policy removed it, or, for a file or artifact, a user may have deleted its chat in claude.ai.

**Exceptions: do not record a deletion.**

1. *Bare `Not found`.* The request failed to authenticate or the path does not exist. Any endpoint, list endpoints included, can send it. The exporter keeps the queue and we check the key and the path. On the Security posture endpoint, this message does not indicate an authentication failure.
2. *`Local sessions are not available.`* Local sessions run on users' machines. While their endpoints are unavailable to our parent organization, every local session call returns this message, the list call too. The session ID plays no part and the condition can be temporary, so the IDs stay queued.
3. *A `pending` remote session.* Remote sessions run in the cloud. One that is still being provisioned has no transcript, and its messages endpoint answers 404 until it starts.
4. *The new projects experience.* A file ID captured before the file's last save usually yields 404 although the file remains. Some such projects are not returned by the API at all, so a 404 doesn't prove that a project or its files are gone.

**Consequence.** The handler checks all four exceptions before it applies the default.